**Where to send feedback on the Zoom Developer Platform Agent Skills**

A developer who finds a bug or a gap in the Zoom Developer Platform Agent Skills, or has an enhancement idea, can open an issue on GitHub. Someone with an improvement already written can send a pull request. General feedback and suggestions can also go to the Zoom Developer Forum (devforum.zoom.us). These three channels are the ones named in CONTRIBUTING.md, the guide kept in the `partner-built/zoom-plugin` folder of the anthropics/knowledge-work-plugins repository on GitHub.